Six browser tabs are open on Yuki's screen whenever she characterizes a new protein: one for its entry, one for the gene, one for structures, and more for annotations. She copies the pieces into a spreadsheet by hand.

Claude can reach these resources through the ToolUniverse integration, a desktop extension that she installs inside the Claude Desktop App. Its biological databases include UniProt for protein knowledge, Ensembl for genomic data and annotations, and RCSB PDB for protein structures. ChEMBL covers bioactive molecules and drug discovery. The NCBI databases include GenBank, RefSeq, and the SNP database, while Gene Ontology supplies annotations of biological process, function, and location.

Yuki can name her protein and ask Claude to gather its annotations, structures, and related bioactive molecules. These are third-party resources, and ToolUniverse takes no responsibility for their accuracy, completeness, or continued availability.